To make a small gain from a Claude API configuration change visible in an eval, four remedies are available, ranked by cost. Rerunning each case more times costs least, particularly under a paired design. Next comes enlarging the case set, then scoring pairwise or on a continuous scale in place of pass/fail. Last is iterating only on cases that discriminate, with a full-set run to confirm afterwards. These are the levers for an excessive noise floor, the half-width of the paired-difference 95% confidence interval on the target metric.